**Do I need read-modify-write and rollback logic around `projects.tags.update`?**

Neither. In the beta Admin API for Claude Enterprise project tags, `client.beta.organization.apps.projects.tags.update` (Python SDK) touches just the tags named in the request, so there's no need to resend the others. It's also all or nothing: should the API refuse even one tag, no tag changes, and there's nothing partial to undo.

Suppose a project has `team` set to `research` and you send only `tags={"cost_code": "CC-4410"}`. The response is a `project_tags` object whose `tags` map lists every tag on the project after the change:

```json
{
  "type": "project_tags",
  "claude_project_id": "claude_proj_01KGp4eZNug9ri4kE35RSppq",
  "tags": {
    "cost_code": "CC-4410",
    "team": "research"
  }
}
```